**`claude plugin configure formatter` fails, though the plugin is installed**

*The short name works with `claude plugin details`, so I assumed it works everywhere. Instead I get `No installed plugin has the id "formatter".`*

The `configure` subcommand is stricter: it doesn't accept a bare `name`. It needs the plugin's full `name@marketplace` id, written as `claude plugin list` shows it. When no loaded plugin has the id you passed, Claude Code prints `No installed plugin has the id "<plugin>".` and exits `1`.

Look up the id first, then pass it in full:

```bash
claude plugin list
claude plugin configure formatter@my-marketplace
```

Replace `formatter@my-marketplace` with the id from your own list. You need Claude Code v2.1.285 or later for `claude plugin configure`.